Quotes from a house-painting company's estimating tool sometimes leave out the primer or arrive as rambling prose. The prompt is one paragraph that mentions measuring, paint and labour in no particular order.

Current Claude models respond well to clear, explicit instructions. A prompt should be specific about the output format and constraints, and should give instructions as sequential steps in numbered lists or bullet points when the order or completeness of the steps matters. Both matter here, because quantities depend on area and no line may be skipped:

```text
1. Calculate the wall area of each room from the measurements.
2. Work out litres of primer, then litres of paint for two coats.
3. Estimate labour hours per room.
4. Return a table with columns Room, Area, Primer, Paint, Hours.
Add no text after the table.
```

Step 4 and the last line state the format and the constraint.